A caseworker spends days trying to find relatives who could support a child, and she asks whether the AI in her agency's software might one day help with that search. For Binti, the child welfare technology company, it was among the stated plans.

At the time of Anthropic's case study, Binti planned to expand Claude's role across the entire child welfare continuum while keeping its commitment to human-led AI. The future applications mentioned included identifying kin who can support a child and helping families access critical resources, always with human judgment at the center. These were described as future uses, separate from Binti's three existing core features. CEO Felicia Curcuru gave the motive: "The positive response from social workers motivates us to develop more AI features that save time and reduce administrative work."